Anika maintains a library that other teams call. She asked Claude Code for a validation fix, and the result changed a function's parameters and touched several unrelated files. Her first impulse is to throw everything away and start over.

Claude Code can be steered with follow-up prompts instead. To correct a wrong approach, she says so and states the constraint that was missed:

```text
that is not right: the function signature needs to stay backward-compatible. try a different approach
```

To narrow a change that grew too large, she names the part to keep and asks for the rest to be undone:

```text
that is too much. keep only the changes to the validation logic in src/forms/ and undo your other edits
```

Both prompts are specific: the first gives the reason the attempt failed, and the second draws the boundary with a path. Anika swaps in her own constraint and directory.